**Decision guide: Does the Anthropic and Deloitte modernization webinar match your question?**

Anthropic and Deloitte offer an on-demand webinar titled "Transform Legacy Systems into Strategic Assets: Code Modernization with AI." The cases below match common needs to what it covers.

**You are planning a COBOL migration or a move to microservices.** Both fall within the stated range. The webinar looks at how leading enterprises accelerate such modernization initiatives with agentic AI, that is, AI that works through multi-step tasks.

**Your mainframe still runs batch jobs that you want to retire.** The strategy portion addresses this case with tested frameworks for decommissioning legacy mainframe batch jobs using serverless functions, which are pieces of code that run without a server for the developer to manage.

**You need to justify the project.** The webinar builds the business case by putting numbers on how technical debt, the ongoing burden of aging code, affects the productivity of developers.

**You want to start small and then expand.** Its implementation guidance describes a phased approach that leads from a pilot to enterprise-wide transformation.

**Schedule and risk are your main concerns.** According to the webinar's description, enterprises that use Claude Code with tested AI-driven software development life cycle frameworks achieve modernization outcomes in weeks rather than years, while keeping critical business logic intact and lowering risk.